**Seeing what the agent is about to run**

Jonas builds a research assistant for a small publisher and wants to record each tool name and its arguments ahead of the call. The `PreToolUse` hook event in the TypeScript Agent SDK fits. A hook is a callback tied to an agent event, and for this event it receives a `PreToolUseHookInput`:

```typescript
type PreToolUseHookInput = BaseHookInput & {
  hook_event_name: "PreToolUse";
  tool_name: string;
  tool_input: unknown;
  tool_use_id: string;
  mcp_server?: McpServerProvenance;
};
```

He reads the tool from `tool_name` and the arguments from `tool_input`. Because `tool_input` is typed `unknown`, he checks its shape before reading properties from it. `tool_use_id` is a string that he stores with the record. The optional `mcp_server` field is present when the tool comes from an MCP server and requires Agent SDK v0.3.274 or later. `BaseHookInput` adds `session_id`, `transcript_path` and `cwd`.